# Who does the certificate work in a Claude Enterprise MCP tunnel

An MCP tunnel in Claude Enterprise runs as a tunnel stack that you deploy. The stack includes a proxy, which needs a server certificate, and a setup component, which can take on some of the certificate work. Three certificate options exist: a setup token, your own CA, and your own server certificate. CA stands for certificate authority. What separates the options is how much you leave to the setup component.

**Setup token.** The setup component handles the most here. It creates the CA and adds it, then issues the server certificate and renews it. The CA key is held in the deployment.

**Your own CA.** You create the CA, and an Owner (someone with the Owner or Primary Owner role) adds it in claude.ai. The CA key still sits in the deployment, and the setup component still issues and renews the server certificate.

**Your own server certificate.** You create the CA and an Owner adds it, as in the previous option. The CA key stays in your own certificate system, and the work of issuing, checking and renewing the server certificate falls to you.

The phrase "your own certificates" covers the second and third options. In both, you create the CA. Creating the proxy's server certificate is the optional extra step that turns the second option into the third. Moving from the setup token to your own CA changes who creates and adds the CA. Moving on to your own server certificate changes where the CA key lives and who looks after the server certificate.